An employment lawyer in Chicago is told by a junior associate that the state has one law on AI in hiring, and she suspects there are two. The AI Governance Currency Watch, a reference file in Anthropic's AI Governance plugin (anthropics/claude-for-legal), lists them separately with status as of May 2026 and calls the second distinct from the first.

According to the file, AIPA (820 ILCS 42) concerns video interview consent and has been in force since 2020. HB 3773, the Human Rights Act AI amendment, came into force on January 1, 2026. It bars employers from using AI to discriminate in hiring, promotion, discipline or discharge, and it requires notice. The file says to verify AIPA with the Illinois General Assembly and HB 3773 with the Illinois Department of Human Rights.